A support engineer named Devon asks his company's assistant to handle a refund, and it sometimes follows the billing team's procedure instead of his own team's. Both procedures come from one Model Context Protocol (MCP) server, and both are called `refunds`.

The server publishes them as skills, folders of agent instructions built around a `SKILL.md`, using the MCP Skills Extension (SEP-2640, created 2026-04-23, Final status). That proposal says names in a server's `skills/list` result SHOULD be unique, but it gives no guarantee. Skills at `acme/billing/refunds` and `acme/support/refunds` share a final path segment, so both are named `refunds`. A skill nested inside another may also share its name with a top-level skill.

The bug is in the host, the application that loads skills for the model: hosts MUST NOT assume that names are unique. Devon's colleagues remove that assumption and identify each skill by its `uri`.